Hana builds deployment pipelines for an online retailer. She wants to check which automated identities belong to a Claude API workspace and add one for a nightly job. She planned to authenticate with the Admin API key she has on hand.

That key won't work. In the Claude API's beta organization endpoints, service account workspace members are listed and created on one path:

```
GET  /v1/organizations/workspaces/{workspace_id}/service_accounts
POST /v1/organizations/workspaces/{workspace_id}/service_accounts
```

The `GET` is List Service Account Workspace Members, and the `POST` is Create Service Account Workspace Member. Both need an OAuth access token carrying the `org:admin` scope, and Admin API keys are not accepted for either one. Hana can get the token by running `ant auth login --scope org:admin`, or it can come from a workload identity federation rule.